Oren, a university lab's systems administrator, has collected addresses copied from a browser and wants to turn them into the list of sites his agent may visit. A second agent needs no list yet, and he is considering leaving it empty.

Both plans need adjusting. In the Anthropic Terraform provider (public beta), the `anthropic_beta_bedrock_agent` resource for a Managed Agents agent on Amazon Bedrock applies the same format rules to `allowed_domains` and `blocked_domains` in its `web_fetch` config. Each entry is a plain hostname such as "docs.example.com", with no scheme, port or path, so Oren trims each address down to its host. A list holds at most 64 entries. An empty list is rejected, so for the second agent he omits the field instead.

```terraform
configs = [{
  web_fetch = { allowed_domains = ["docs.example.com"] }
}]
```